**"Delete what Claude has learned about my writing" and open chats**

"Delete what Claude has learned about my writing" in Claude for Outlook affects work in progress as well as stored data. If a read of sent mail is under way, the action stops it or keeps it from saving anything. It also starts a new chat, because the open one holds scratchpad text. A chat that is open in another pane is not closed, but it can no longer save the scratchpad if it had read it.